**Prompted line output as the substitute for structured outputs when citing**

Prompted line output is the approach for getting structured data and citations together from the Claude API, since structured outputs cannot be used with citations. The prompt asks Claude to answer with one line per field, and the developer's own code parses those lines into a record. This is how to get a citation for each extracted value. One kind of wording should stay out of both user and system prompts: a demand for JSON alone, such as "Return only a JSON object, no other text." The API accepts such a request, but the response might contain few or no citations.